One is the maximum number of participant video streams that a Zoom RTMS client can have selected at once, according to the Zoom plugin's RTMS lifecycle guide in anthropics/knowledge-work-plugins. Subscribing successfully to a second participant therefore displaces the first, because the most recent successful subscription wins. The selection is made over the signaling WebSocket by naming the participant's `user_id`, setting `subscribe` to true and adding a `timestamp`. The request is `msg_type: 28`, called VIDEO_SUBSCRIPTION_REQ:

```javascript
signalingWs.send(JSON.stringify({
  msg_type: 28, // VIDEO_SUBSCRIPTION_REQ
  user_id: userId,
  subscribe: true,
  timestamp: Date.now()
}));
```